**Q: How does the Claude Code iMessage plugin know which addresses are mine, and why doesn't it mistake its own replies for my messages?**

At boot, the plugin's server reads two fields from the Messages database, `chat.db`: `message.account` and `chat.last_addressed_handle`. Those give it your own addresses, and messages from them skip the access gate entirely.

The second part needs a separate mechanism, because your input and the server's replies both appear in `chat.db` as from-me. To tell them apart, the server maintains a 15-second window of text that it recently sent and matches messages against that window.